**Replace the network function or only adjust it?**

At a furniture-rental startup, one engineer wants the product Q&A bot's `claude-opus-5-6` calls to go through a different HTTP library. Another only wants to tweak how each call is sent. They disagree about which change the Anthropic TypeScript SDK allows; it allows both.

By default the SDK requires a global `fetch` function to be defined. To use a different implementation, hand it to the client or polyfill the global:

```typescript
import fetch from "my-fetch";

const client = new Anthropic({ fetch });
// or: globalThis.fetch = fetch;
```

When the function itself is fine, leave it in place and supply `fetchOptions`, an object of `RequestInit` options (the settings that `fetch` takes):

```typescript
const client = new Anthropic({
  fetchOptions: {
    // `RequestInit` options
  }
});
```

The first engineer's goal calls for the `fetch` option or the polyfill, and the second's for `fetchOptions`, which can also be given on an individual request.